# Decision guide: preparing Claude Code runs that nobody is watching

Background and unattended runs can't answer a prompt. These questions follow changes in Claude Code 2.1.326, dated November 16, 2026.

**Does the run use `claude --bg` with an added folder?**
If the folder isn't trusted yet, `claude --bg` refuses it. A local terminal session shows the trust prompt for such a folder through `--add-dir` or `/add-dir`, so accept it there first.

**Are you choosing bypass permissions mode to avoid all prompts?**
The release changed some tool calls in that mode to ask for approval, and to be denied where nobody can be asked. For PowerShell, the tool started asking about some more commands even in this mode and refusing some. Expect occasional denials.

**Are you choosing auto mode with allow rules?**
Prefer exact rules or rules that name a program. Auto mode, where a safety check decides on commands, began ignoring some wildcard shell allow rules, such as ones with no program name or ones starting with `$HOME`. On Windows, wildcard rules whose program is a backslash path became subject to auto mode's judgment and could be blocked, whereas exact rules kept their allow.

**Is the job on a self-hosted runner with `--trust-workspace false`?**
Keep the values it needs in user or managed settings. Runners under that flag were changed to ignore more repository settings.

**Does the job end by removing a git worktree?**
Let background subagents and shell commands finish. `ExitWorktree` was changed to refuse removal while one may still be running there, unless Claude passes `discard_changes`.